**We need to schedule a few hundred Zoom meetings in one day through the API. How do we get around the per-user cap?**

Zoom allows 100 meeting creates or updates per day per user, so the rate-limiting guide in the partner-built Zoom plugin (Anthropic's knowledge-work-plugins repository) spreads the work over several host users, rotating through them in turn:

```javascript
const hosts = ['host1@co.com', 'host2@co.com', 'host3@co.com'];
let hostIndex = 0;

for (const meeting of meetingsToCreate) {
  const host = hosts[hostIndex % hosts.length];
  await zoom.request('POST', `/users/${host}/meetings`, meeting);
  hostIndex++;
  await sleep(100); // Prevent per-second burst
}
```

The modulo expression cycles back to the first host after the last one. The 100 ms sleep handles a separate concern, preventing a per-second burst of requests.